A radiologist asked to review a cancer trial draft finds that it says only "scans will be performed," which leaves each hospital guessing how to take and read them. The clinical-trial-protocol skill in Anthropic's life-sciences repository has the imaging part of Section 8.2 state these details. The protocol names the modality (CT, MRI, PET, X-ray or ultrasound) and the anatomical coverage, such as chest/abdomen/pelvis or brain. It gives acquisition specifications, including contrast versus non-contrast and slice thickness. The assessment criteria for reading the scans are named too, with RECIST v1.1, modified RECIST or WHO criteria as the options listed. Central imaging review is included as quality control if applicable, and images are stored in PACS in DICOM format. Scan timing follows the Schedule of Activities.